The Common Room watchlist skill sets a fixed wording for champion job changes: Claude reports each one as "role started [Month YYYY]", lists them newest first, and never calls a move new or recent. When the skill runs as a scheduled task, that task's prompt can list the moves already reported so that later runs skip them. The skill belongs to the partner-built Common Room plugin in anthropics/knowledge-work-plugins.